A woman who runs a small ceramics shop wakes most mornings to unanswered messages: one on her website, two on Instagram, a few on WhatsApp. Some shoppers asked about sizes at midnight and had gone elsewhere by breakfast. She wants something that can talk to customers while she sleeps.

MyChatBot, which is listed in the Claude marketplace, is made for this. It gives a business an AI sales agent, a program that holds conversations with customers, and that agent works on the business's website, Telegram, WhatsApp and Instagram. According to MyChatBot's listing, the agent answers questions, recommends products, captures leads and takes orders around the clock. For the ceramics seller, that covers her three busy channels, with Telegram available as a fourth if she opens one.